# Worked example: a Cowork fix that lasted one boot

Priya runs the Claude desktop app, which is in beta on Linux, on Debian 12 with a native Wayland session. She opens Cowork, the part of the app for longer agentic work, which on Linux runs tasks in a virtual machine. Instead of starting, it shows "Cowork requires the `vhost_vsock` kernel module".

**Step 1: load the module.** She runs this in a terminal:

```bash
sudo modprobe vhost_vsock
```

Back in the app, which is still open, nothing has changed. The app tests Cowork's requirements once, when it launches, so meeting whichever requirement a message names is half of the fix and restarting the app is the other half. She quits, relaunches, and the message is gone.

**Step 2: make it persist.** After she reboots the next morning, the same message returns. The `modprobe` command loaded `vhost_vsock` for the current boot only. To have the module load at every boot, she writes its name to a configuration file:

```bash
echo vhost_vsock | sudo tee /etc/modules-load.d/vhost_vsock.conf
```

For the session already running, she repeats `sudo modprobe vhost_vsock` and restarts the app once more.

**Step 3: a separate problem.** Priya also finds that the Quick Entry global hotkey doesn't respond, while it works for a colleague whose session uses X11. This matches how the Linux beta behaves: the hotkey works on X11, and on native Wayland it requires the desktop environment's GlobalShortcuts portal. Her next check is whether her desktop environment supplies that portal.